**Question:** Fresh setup token in hand. Won't running setup again on our Claude Enterprise MCP tunnel just mint a new CA?

**Answer:** It won't, because the setup component keeps a stored certificate authority (CA) when it runs again. To replace a CA that setup created, you delete the stored one first, working in the cluster or on the first host, and then run setup.

Treat the deletion carefully. Wait until the tunnel has room for a new CA under its limit of two. Deleting can't be undone, and nothing can renew the server certificate until setup passes, so run setup immediately afterward. These steps are only for tunnels deployed with no supplied certificate; `caSecret` or `serverCertSecret` in Helm values means a different procedure.